**Why 1024 for the index dimension in the Claude Cookbook Pinecone example? Arbitrary?**

It isn't arbitrary; the number comes from the embedding model. The February 2024 Python notebook on retrieval-augmented generation with Pinecone creates its embeddings with Voyage's `voyage-2` model, and 1024 is the dimensionality of `voyage-2` embeddings, meaning the count of numbers in each vector. The index is set to that dimension for this reason.

```python
index_name = "amazon-products"

pc.create_index(
    index_name,
    dimension=1024,  # dimensionality of voyage-2 embeddings
    metric="dotproduct",
    spec=spec,
)
```

Here `pc` is the client from `Pinecone(api_key=PINECONE_API_KEY)`, and `spec` is `ServerlessSpec(cloud="aws", region="us-west-2")`. The same call names the index `amazon-products` and sets its metric to `dotproduct`.